One shell tool, three tools for reading and changing files, two for pattern searches and two for the web add up to the eight built-in tools of Claude Managed Agents. By name, in that order, they are `bash`; `read`, `write` and `edit`; `glob` and `grep`; and `web_fetch` and `web_search`. A single prebuilt toolset supplies the whole group, and its type is `agent_toolset_20260401`.